# Troubleshooting: three refusals when connecting an authorization server in Claude Tag

An authorization server connection lets Claude trade a short-lived identity token for an access token from an OAuth 2.0 server you run. An organization Owner, or an admin with full Claude Tag management permission, creates it in the **Authorization servers** section of the **Federated agent access** page. These messages can stop the dialog.

**"The issuer URL must be an https URL on the same host as the token endpoint. Leave it empty to use the token endpoint as the audience."**

*Cause:* the value in **Issuer URL** isn't an HTTPS URL on the host that serves the token endpoint.

*Fix:* type the issuer identifier that your server uses on that host, or clear the field.

**"The allowed hosts can't include the token endpoint's host"**

*Cause:* two things are true together. An entry in **Allowed API hosts** covers the token endpoint's host, either by name or through a wildcard, and the endpoint's address has no folder of its own.

*Fix:* change either condition. Serve the token endpoint from a host other than the APIs' host, for example `auth.example.com` beside `api.example.com`. Or use an endpoint address that has its own folder, as `/oauth2` is in `https://auth.example.com/oauth2/token`.

**"This token endpoint is already connected in the bundle"**

*Cause:* the server already has its one connection, which sits in an access bundle. Claude uses a connection in the channels where its bundle applies.

*Fix:* don't try to connect the server a second time. Take the bundle that already holds the connection and apply it in the place where you need the server. Federated connections are managed on the Connectors tab.